Limiting Claude API access to just one workload identified by Idira Secure Workload Access (SWA) takes two match values: the complete SPIFFE ID and the Anthropic audience.

```json
"match": {
  "subject_prefix": "spiffe://prod.example.com/k8s-nodegroup/ns/my-namespace/sa/my-service-account",
  "audience": "https://api.anthropic.com"
}
```

An example configuration places this block beside `name`, `issuer_id` (`fdis_...`), `workspace_id` (`wrkspc_...`), `oauth_scope: "workspace:developer"`, `token_lifetime_seconds: 600` and `target: {"type": "service_account", "service_account_id": "svac_..."}`. Together these fields form a Workload Identity Federation federation rule.